Success, error, warning and info each have a commonly used sidebar color in Zoom Team Chat message cards, according to the Message Card Components Reference of the partner-built Zoom plugin in Anthropic's knowledge-work-plugins repository. An informational message takes blue, `#3b82f6`. A warning takes orange, `#f59e0b`. An error is marked in red with `#ef4444`, and a success in green with `#10b981`. The chosen hex code goes in the `sidebar_color` property of a `section` component, which groups other components.

```javascript
{
  "type": "section",
  "sidebar_color": "#f59e0b",
  "sections": [
    { "type": "message", "text": "Grouped content" }
  ]
}
```